**I was going to grab the chat and video controllers right after CreateMeetingService, before joining, so they're ready to go. That's fine in the Zoom Windows Meeting SDK, isn't it?**

No. The Zoom plugin for Claude, in Anthropic's knowledge-work-plugins repository, has a Windows Meeting SDK authentication guide that names this as a common mistake: getting controllers before joining. Its instruction is to always wait for the `MEETING_STATUS_INMEETING` callback, because until then the getters return `nullptr`. The guide's listener fetches controllers from inside `onMeetingStatusChanged`, the callback that reports meeting status:

```cpp
case MEETING_STATUS_INMEETING:
    g_inMeeting = true;
    SetupControllers();  // NOW safe to get controllers
    break;
```

In that example, `SetupControllers()` is the app's own function, and it calls `GetMeetingAudioController()`, `GetMeetingVideoController()` and `GetMeetingChatController()` on the meeting service.